**Is a label change on a stored secret really restricted?**

A photography studio's PHP script stamps each stored gallery login with a friendlier name and a "last reviewed" tag. The developer assumes this is harmless, since the secret itself is never touched. The script runs in a `limited` cloud sandbox on Claude Managed Agents (beta).

The Claude API restriction covers it all the same. Updating only a vault credential's `display_name` or `metadata` returns 403, as does creating or updating a vault. PHP and Java write the first field as `displayName`, while C# and Go use `DisplayName` and `Metadata`.

For a key from another organization, the error rolls out in stages from December 14, 2026. For the session's organization's key, it begins at a later date. The labelling job should be moved out of the sandbox even though it may pass today.